# Decision guide: list the models yourself, or let discovery fill the picker?

An administrator of Claude Desktop on third-party (3P) controls the model picker in the Claude and Code tabs through the keys under **Models** in the in-app configuration window. Those keys set the models on offer, the starting model and effort level of each new conversation, and the effort levels open to users. An early choice is whether to set `inferenceModels`, the key that lists the picker's models.

## Set `inferenceModels` when you want to choose the list

The picker offers the models that you list, and order determines the default. New chats, tasks, and Code sessions open on the first entry until a user picks another model.

## Leave it unset when the provider's list should be used

This option requires a provider and credential kind that support model discovery. Claude Desktop then reads the provider's model list at launch and fills the picker from it. If you haven't set a default model, the default depends on the provider:

| Provider | Default model |
|---|---|
| Claude API, Claude Platform on AWS, Claude Models on Google Cloud (Anthropic managed) | Claude Code's default model, shown first in the picker |
| Any other provider | The first discovered model |

For the first row, Anthropic's model catalog names the model. Where the app doesn't fetch the catalog, the copy that ships with the app names it. Devices managed by the Enterprise Admin Console behaved differently before Claude Desktop 19.28495.1, when they used the first discovered model.